Support agents at a webinar company complain that the self-test page feels sluggish while it runs, and that they have no results to look at afterwards. Jonas, who maintains the page, built it on the Zoom Probe SDK, Zoom's web diagnostics kit.

The Probe SDK runbook in the partner-built Zoom plugin (Anthropic's knowledge-work-plugins repository) gives three pieces of advice on event and state handling:

- Keep the stream lifecycle explicit with `releaseMediaStream`.
- Keep the stats callback lightweight and avoid blocking the UI thread. The runbook's lifecycle shows a `statsListener` argument in `startToDiagnose(jsUrl, wasmUrl, config, statsListener)`.
- Persist a snapshot of the final report before cleanup.

Jonas checks his code against each point. He looks for heavy work inside the stats callback, confirms that streams are released explicitly, and saves the final report before `cleanup()` runs.